**What does a trace file look like in a `/claude-api build-eval` eval?**

When you build an eval for a Claude-powered app with `/claude-api build-eval`, the runner saves each case's full conversation as `traces/<id>_rep<k>.json`. The file is a JSON list of turns. This example shows a trading assistant that calls one tool before answering:

```json
[
  {"role": "system", "content": "You are a helpful trading assistant."},
  {"role": "user", "content": "What's AAPL trading at?"},
  {"role": "tool_call", "name": "get_quote",
   "content": "{\n  \"symbol\": \"AAPL\"\n}",
   "thinking": "Need the current price."},
  {"role": "tool_result", "content": "{\"price\": 187.42}"},
  {"role": "assistant", "content": "AAPL is trading at $187.42."}
]
```

Every turn has a `role` and a `content`. The allowed roles are `system`, `user`, `assistant`, `tool_call` and `tool_result`, and a turn may also carry `thinking`, `name` or `attachments`.